**What to read before giving a sandboxed agent a customer's token**

Planning to let an agent call Claude from a sandbox using one customer's access token under Linked billing? There is a step to take before any profile or credentials file is set up. This setup is part of the Claude Platform OAuth beta, and one clause of Anthropic's legal terms should be read first: 4.1(b) in the Linked Billing Beta Terms. If something in that clause is unclear, ask your Anthropic account team.